"The file is gone again," a surveyor's app developer concluded, and he added a loop that re-uploads the site plan whenever a download returns 404. The loop did not help. His code calls the Claude API from a `limited` cloud sandbox on Claude Managed Agents (beta).

File upload and download requests from these sandboxes can fail with a 404 that is really a sandbox restriction. Its message does not name the cause, unlike restriction errors that mention the sandbox or the organization, so it passes easily for a missing file.

The step that settles it is checking which organization owns the API key that the code uses. If another organization owns it, he should drop the re-upload loop and move the file upload and download calls out of the sandbox.